Museums buy an audio-guide scripting service that is hosted on Claude Models on Google Cloud (Google managed). A curator's IT contact asks where safety data from the museum's requests is kept and whether the museum can hold it. The developer needs to know which model to use and where to begin.

Enterprise Frontier Safeguards (EFS) answers the request, since it lets an eligible customer use supported models with safety data in a bucket that the service or the museum holds. On Claude Models on Google Cloud (Google managed), EFS for customer traffic is in beta on the Messages API and covers just Claude Fable 5.2, Claude Fable 5.1 and Claude Fable 5. The developer picks one of those. To get started, he uses that platform's own Google Cloud setup steps in place of the Claude Platform ones. Offering EFS also requires Anthropic's approval.